Business owners will not trust a skill to run unattended if it is full of words they do not use. A custom skill should therefore borrow the owner's vocabulary, so that someone who says "the carrier file" finds carrier file in the text rather than a generic business term. Both the instruction and the reasoning come from `build-agent`, the skill in Anthropic's Small Business plugin that turns repeated manual tasks into reusable skills.